**Telling Claude which checks must pass**

Suppose a team requires a build ending in "Build succeeded", fully green tests with none skipped or deleted, and a lint run with zero warnings, all shown before Claude calls a task finished. These rules can be written as follows:

```markdown
## Verifying your work

- Build: make build (must finish with "Build succeeded")
- Test: make test (all green; never skip or delete a failing test)
- Lint: make lint (zero warnings)

Run all three before reporting any task complete, and paste the output.
If a test fails, fix the code, not the test.
```

This is the example CLAUDE.md verification block from Claude Academy's AI-native SDLC playbook.